A lockfile that holds the Anthropic TypeScript SDK at an old release can rule out the sturdiest custom tool client for Claude Managed Agents (beta). That client, the reference custom tool loop, reconnects, retries failed sends and handles calls that need approval. It won't work on any SDK from before permission policies reached custom tools, the tools your own code runs for the agent. The first version with them is `@anthropic-ai/sdk` 1.19.0, so anything lower must be upgraded.